**Four mistaken beliefs about streaming from the Claude Messages API**

*"Every platform that supports streaming sends plain server-sent events."* Streaming messages is stable on the Claude API, Amazon Bedrock, Amazon Bedrock's `bedrock-runtime` endpoint, Claude Platform on AWS, Microsoft Foundry, and Claude Models on Google Cloud in both its Anthropic managed and Google managed forms. One of these carries an exception: the `bedrock-runtime` endpoint does not stream plain server-sent events (SSE). A parser written for plain SSE should not be assumed to work there.

*"The kind of event is only in the SSE header line."* It appears in two places. An event has an SSE name, for example `event: message_stop`, and its JSON data includes a `type` with the matching value. Content blocks are identified separately by `index`, which equals the block's position in the final Message's `content` array.

*"Total tokens are the sum of the `usage` values."* The token counts in the `usage` field of a `message_delta` event are cumulative. Since a stream has one or more `message_delta` events, adding them up overstates the total whenever there is more than one. A later count already includes the earlier ones.

*"A content block is always built from deltas."* A block may have any number of `content_block_delta` events, and that number can be zero. A `web_search_tool_result` and other server tool results arrive whole. So does the `fallback` block that marks each model boundary of a server-side fallback. `redacted_thinking` blocks also come without deltas, except when token estimates are asked for.